One snow plowing customer owns a single driveway, and another manages six rental houses. The contractor's PHP dispatch app currently gets every location back from Claude in one comma-separated string and splits it afterward.

Structured outputs on Claude Platform, which fits Claude's reply to a JSON schema, can return a list of objects instead. In the PHP SDK, the element becomes its own `StructuredOutputModel`, and the array property points to it with `itemClass`:

```php
class Address implements StructuredOutputModel { use StructuredOutputModelTrait; public string $street; }

class Customer implements StructuredOutputModel
{
    use StructuredOutputModelTrait;

    #[Constrained(itemClass: Address::class, minItems: 1)]
    public array $addresses;
}
```

Both `itemClass` and `minItems` are sent in the schema and enforced by the API, with `minItems` limited to 0 or 1. A `/** @var Address[] */` docblock is the other way to declare the element type. The wrapper class matters, because arrays of scalars such as `string[]` emit an unconstrained `{"type":"array"}` with no `items` schema.